A developer who needs a Claude Tag Bundle's name, description, or instructions finds all three in one object. Someone looking there for what the Bundle grants access to will not find it, since the object leaves access out. In the beta Claude Tag API for Claude Enterprise organizations, this is the Bundle object, `beta_claude_tag_bundle`, on `beta/organization/claude_tag/bundles`.